**Be ready to deploy before you swap a webhook secret**

A receiver needs its new signing secret immediately after a swap, so have the means to install it at hand. For organization webhooks on the Claude API (beta), the old value has no remaining use once it is replaced. Events that predate the swap are no exception, since their retries carry signatures from the new secret too. The Admin API request that starts all this is `POST /v1/organizations/webhooks/{webhook_endpoint_id}/regenerate_signing_secret`.